A subtitle-translation service on Claude Platform retries refused requests with freshly assembled input. Its developer has heard that a refusal can come with credit to use on the retry, and he adds a note to the backlog: "claim it on every retry."

The feature is fallback credit, and a retry redeems it using the refusal's credit token. The note overlooks three things. There are conditions for when a refusal has a credit token, so his code has to check whether one is present. There are also conditions on what the retry must match, which matters to a service that rebuilds its input each time. Finally, the handling is specified for each mode and platform.

He rewrites the backlog item as steps: learn when a token is issued, compare his rebuilt retry against the matching requirements, and follow the redemption handling described for the mode and platform that the service uses.